**Q: I'm used to giving Claude a token budget for thinking. What number should I set for a tool-calling agent on Claude Sonnet 5.5?**

None, because there is no thinking token budget on current models. On Claude Sonnet 5.5 thinking is adaptive, and you control how hard the model thinks with an effort level in `output_config`. In the Python SDK for the Claude API, the arguments are:

```python
thinking={"type": "adaptive"},
output_config={"effort": "high"},
```

Choose the level to fit the task. `"high"` is the default. `"low"` and `"medium"` trade depth for speed and cost, while `"xhigh"` and `"max"` are for the hardest problems. At lower effort, adaptive thinking may skip thinking entirely on easy requests. Thinking tokens count toward `max_tokens`, so leave headroom there.